**Q: Where do I find Anthropic's security certifications and penetration test results? I'm reviewing Claude Enterprise before we deploy.**

Go to the Anthropic Trust Center. It provides Anthropic's certifications, including SOC 2 Type II and CSA STAR, along with pen test (penetration test) reports and compliance documentation. For a Claude Enterprise deployment, the Trust Center is one of two places to review security details during technical setup, and the Enterprise Plan Overview is the other. If your review checklist asks for SOC 2 Type II, CSA STAR, or pen test reports, all three are found in the Trust Center.